**Walkthrough: following one organization's ID through three Compliance API surfaces**

This trace follows an organization named Acme Engineering through the Claude Compliance API.

**Step 1: List organizations.** The record for Acme Engineering has `"uuid": "91012d09-e48b-438e-a489-1bebfd8fa6f9"`.

**Step 2: effective settings.** That UUID goes into the path of a request that reads the enforced settings of one organization per call:

```bash
curl --fail-with-body -sS \
  "https://api.anthropic.com/v1/compliance/organizations/91012d09-e48b-438e-a489-1bebfd8fa6f9/settings" \
  -H "x-api-key: $ANTHROPIC_COMPLIANCE_ACCESS_KEY" \
  -H "anthropic-version: 2026-10-21"
```

The target has to be one of the parent's linked organizations. The parent organization's own ID is not valid here. In the response, the top-level `organization_id` repeats the same unprefixed UUID, so it matches the `uuid` from step 1 with a plain string comparison.

One part of the response is not specific to Acme Engineering. The `api_keys` array covers every Compliance Access Key configured for the parent organization, so repeating the call for a sibling organization yields the same array. A key for one organization behaves differently and lists only that organization's keys.

**Step 3: Activity Feed.** Suppose a value differs from what last month's call returned. The settings endpoint cannot explain the difference, since it keeps no snapshots and shows only the state at the moment of the read. The Activity Feed is where you audit who changed what and when, and changes to most of these settings surface there as events. The identifier format shifts at this step: `organization_id` on Activity Feed records, as on chat and project records, uses the `org_`-prefixed form. An exact match against the bare UUID from step 2 will find nothing.

If the question is instead how Anthropic's recommended security controls currently evaluate, the place to look is Security posture in the Compliance API.